**`/v1/messages` and `/v1/chat/completions` in Linked billing**

`/v1/messages` (the Messages API) and `/v1/chat/completions` (OpenAI SDK compatibility) are the two Claude API endpoints on which an app can charge a request to its customer's own Claude organization. That charging is done through Linked billing, a beta feature of Claude Platform OAuth. The Messages API carries one exception: a request that uses billable code execution can't be billed to the customer, so the app's organization has to send it as a request that it pays for.